A workspace administrator keeps a table of who can open each page that her marketing team made in Claude, refreshed daily from recently changed items. A colleague moved a campaign page into a shared folder, and her table still shows it as visible to its owner alone.

In the Claude Compliance API, `GET /v1/compliance/apps/code/artifacts` reports visibility in each Artifact's `read_mode` field. The value `owner` means only its owner can view it, `users` means a named set of users, `org` means every member of its organization, and `public` means anyone on the internet.

Her table is stale because folder changes, such as sharing or unsharing a folder or moving an Artifact or folder, can change `read_mode` without changing `updated_at`. Filters on `updated_at` do not pick those changes up. To see the current `read_mode`, she omits the time filter.